On a retry that follows a refusal, one group of tokens can be billed more cheaply: those the refused Claude request had read from its cache. They are charged as cache reads on the fallback model (the model serving the retry) where cache writes would have been charged, at that model's own read price, which varies between models. All other items keep their usual model prices, and no fee is added. The beta feature responsible is fallback credit, enabled with `fallback-credit-2026-07-01`.